A team that wants a comprehensive productivity report on its Claude Code use can have Claude Code write one, drawing on Linear through the Linear MCP integration. A ready-made prompt for this job is published in the Claude Code ROI Measurement Guide, the GitHub repository anthropics/claude-code-monitoring-guide, where ROI stands for return on investment. The file holding it is named report-generation-prompt.md.